Looking through the nine fields of a Claude Managed Agents agent object, a developer finds no top-level key named for subagents, none for dynamic workflows and none for the advisor. All three share one home instead. Whether the goal is adding subagents, setting up a dynamic workflow or bringing in an advisor, the configuration goes into the same optional object on the agent, and that object's name is `multiagent`.